After web search was added to a birdwatching app on Claude Sonnet 5.6, its Python call to `client.messages.parse()` stopped finding the sightings JSON. The display code also assumes that species comes first and habitat second.

Both assumptions need to change for structured outputs on the Claude API. At `stop_reason: "end_turn"`, the JSON is in the last `text` block. `messages.parse()` in Python and TypeScript reads the first one, so a request with server tools should use `messages.create()` with `output_config.format`. The order of values can vary, so read them by key.

```python
if response.stop_reason == "end_turn":
    blocks = [b for b in response.content if b.type == "text"]
    data = json.loads(blocks[-1].text)
    species = data["species"]
    habitat = data["habitat"]
```